Pre-configured plugins are what Anthropic's Claude adoption roadmap for financial firms tells champions, the pilot's first users, to rely on so they get value in their first session. The roadmap calls the obstacle the cold-start problem: a person who opens Claude Cowork without knowing what to do will close it. Someone who opens it, types the command below and gets something useful in ninety seconds will come back.

```
/morning-briefing
```